**Q: Getting a 404 fetching a Claude Tag bundle target by an ID I know was valid. Why?**

Two cases are documented for this. Get Bundle Target, in the beta Claude Tag API, returns one Bundle Target, meaning one attachment of a Bundle to a Slack channel or workspace:

```
GET /v1/organizations/claude_tag/bundles/{bundle_id}/targets/{target_id}
```

It returns 404 if `target_id` identifies a Bundle Target that belongs to a different Bundle than the `bundle_id` in the path. It also returns 404 if that Bundle Target has been detached. Check first that the two identifiers belong together, then whether the Bundle has since been detached from that channel or workspace.